**Q: If Claude builds me a project tracker in Cowork, I figure it's gone once the session ends and I'll need to rebuild it next week for fresh numbers. True?**

That isn't the case for artifacts. In Claude Cowork, artifacts are dashboards, trackers and comparison views, and they stay in the sidebar between sessions. You can open one any time. To get fresh numbers, ask Claude to refresh the artifact with current data from your connectors, the links you've authorized to tools such as Jira or Salesforce. Next week, open the same tracker from the sidebar and request a refresh.